# Troubleshooting Skill content scanning in claude.ai and Claude Cowork

Skill content scanning is the automated security check that Claude Enterprise organizations can enable for custom Agent Skills, the directories of instructions and scripts that members add for Claude. It looks for signs of malicious behavior, including hidden code execution, transfer of your data to an outside service, and instructions that tamper with Claude's safeguards.

**A newly uploaded Skill can't be used.**
Two scan states block a Skill: the scan failed, or the scan hasn't completed. For a failure, an organization owner can allow some Skills anyway, as can a member whose custom role can manage **Libraries**.

**A Skill works but shows a caution notice.**
It passed its scan with a warning. That result leaves the Skill usable, with the notice in front of it.

**Uploads in claude.ai or Cowork aren't being scanned.**
First check the setting. In claude.ai, open **Organization settings**, go to the Policy settings page, and look at **Plugin security scanning**. Then check the organization's data handling configuration, since scanning doesn't apply under some of them, such as zero data retention (ZDR), HIPAA readiness or customer-managed encryption keys (CMEK).

**An older Skill was never scanned.**
The scan covers Skills that members upload or edit after the setting is on. It doesn't apply to Skills that were already in the organization when the setting was enabled.

**A Skill passed, and someone wants to skip manual review.**
Complete the review checklist regardless. Scanning should be on wherever it is available, but its role is to complement that checklist.